The "Select" option on the web version of Claude starts a bulk deletion of conversations, and how to reach it depends on the library's layout. On consumer products such as Claude Free and Claude Pro, a user who doesn't see "Select" should click the filter icon first. In a library with a Chats tab, the path is to hover over a chat, click "···," and then click "Select." In a library that has tabs but lacks a Chats tab, the user hovers over a chat in Recents and selects its checkbox.